One follow-up round is all that a tabletop game publisher's pipeline allows. It writes campaign sourcebooks in Claude Message Batches on `claude-fable-5-2`, continues the unfinished ones once, and still ships some books that stop mid-chapter. The developer also tried streaming the follow-up to watch progress.

With Resumable Messages (beta, header `resumption-2026-10-08`), continuing is a loop. A paused result has `resumption` in `stop_details` with `type` set to `available` and a `token`. As soon as the results are in, that token goes back in a new batch, inside the request's `params`:

```json
"resumption": { "type": "enabled", "token": "Er0BCkYIBxgC..." }
```

The request ends with one `assistant` message holding the turn's `content` blocks so far, if any block is complete. It must not be streamed, since batches don't support streaming. When the new batch ends, the pipeline checks the results again and resubmits any new token, repeating until the turn ends.